A platform engineer has a tool that each teammate runs on their own machine through a Claude Code plugin, and she now wants it hosted in one place. The plugin-dev toolkit's reference on MCP (Model Context Protocol) server types describes this as migrating from stdio to SSE (Server-Sent Events). She deploys the server and replaces the `command`/`args` entry with a type and URL. Before:

```json
{
  "local-server": {
    "command": "node",
    "args": ["server.js"]
  }
}
```

After, with an example URL:

```json
{
  "hosted-server": {
    "type": "sse",
    "url": "https://mcp.example.com/sse"
  }
}
```

The reference also covers moving from HTTP to WebSocket, where `"type": "http"` with `https://api.example.com/mcp` becomes:

```json
{
  "realtime": {
    "type": "ws",
    "url": "wss://api.example.com/ws"
  }
}
```

It lists the benefits of that second migration as real-time updates, lower latency and bi-directional communication.